Writing settings by hand for three departments, Rafael hits a puzzle: there are four ways to log the Claude desktop app in to Google, yet he can find only three values to choose from.

The count is correct. In Claude Desktop on 3P (19.9903.0 or later), the key `inferenceCredentialKind` names the authentication method for Claude Models on Google Cloud (Anthropic managed), the Claude API operated by Anthropic and billed through Google Cloud. Two methods share one value:

- `interactive`: in-app Google sign-in, which needs 19.28495.1 or later
- `vendor-profile`: gcloud sign-in or a credentials file
- `helper-script`: an executable that prints a Google access token

Rafael's sales staff sign in through the browser, so they get `interactive`. His developers use the gcloud CLI and his lab machines use a distributed file, so both get `vendor-profile`; only the lab machines also need `inferenceVertexCredentialsFile`.